**What can I group by in the Compliance API's Security posture results? Leadership wants a per-area breakdown.**

Use `section`, the only grouping field on a control entry, with values such as `identity_access`. Counting by it works. In Python, with `posture` as the parsed response:

```python
from collections import Counter
passed_by_section = Counter(
    c["section"] for c in posture["controls"] if c["rating"] == "passed"
)
```

Tell your readers that the rows won't match the Security posture page. The page groups controls by product, and it does not build those groups from sections alone, so its breakdown can't be reconstructed from the response. The response also carries no per-group counts, which leaves any breakdown for you to compute.